`thinking_turns` is the unit used by the `keep` option of `clear_thinking_20251015`, the thinking block clearing strategy in the Claude API's beta context editing feature. Its value N includes the assistant turn in progress, and it also includes turns that contain no thinking blocks. This Python edit keeps thinking from the last 3 assistant turns, one of which is the turn in progress:

```python
{
    "type": "clear_thinking_20251015",
    "keep": {"type": "thinking_turns", "value": 3},
}
```